**SEP-2596: why revision support affects the deprecation window**

SEP-2596, created on 2026-04-17, gives Model Context Protocol features a deprecation window, meaning a minimum of twelve months between deprecation and removal. The proposal notes that this window depends on a policy it does not set: the length of time Tier 1 SDKs (a tier from the SEP-1730 SDK tiering system) support a given specification revision. That support length determines whether the deprecation window is observable in practice for the people who consume those SDKs.